**The figures block in root-cause-capa**

The root-cause-capa skill in Anthropic's Claude for Manufacturing plugin tells Claude to print every figure from the computation, comparisons included. The control limits, the measured value and how many times over the limit that value is all come out of the same code and go into the figures block, whose rules are in `../../shared/computed-figures.md`. The written prose then quotes that block. The skill gives its reason directly: "Computing a limit in code and then dividing by it from memory is how a correct chart gets a wrong sentence written under it."